`/law-student:socratic-drill` is one of several drilling commands in the law-student plugin of Anthropic's Claude for Legal repository. In this drill the tool asks, the student answers, and the tool pushes back. `/law-student:cold-call-prep` predicts the professor's questions and then drills them. A third command, `/law-student:flashcards`, generates flashcards or drills them, Leitner-style (a spaced-repetition method for reviewing cards).